**`input_transformations` for production monitoring**

The `input_transformations` array in a Claude API response reveals thinking blocks that failed the prefix check, the test for changed `system`, `tools`, or earlier messages, yet reached the model without an error. That can happen on Claude Fable 5.1, Claude Opus 5.5, Claude Sonnet 5.5, and Claude Haiku 5.5. To monitor production traffic:

1. Send the `thinking-binding-controls-2026-08-01` beta header.
2. Leave `prefix_mismatch_behavior`, the setting that forces an error or a drop, unset.
3. Log the array from each response.

The header adds the array and doesn't change what the model receives.